**Counting a Sentry project's events over time**

Counts of received, rejected or blacklisted events for one Sentry project can be pulled at a resolution of `10s`, `1h` or `1d`. The `stat` parameter picks which count (`received`, `rejected` or `blacklisted`), `resolution` picks the interval, and `since` and `until` are the two remaining parameters. The `sentry-api` skill in Anthropic's claude-tag-plugins repository documents the call in its endpoint reference as the project stats endpoint:

```
GET /api/0/projects/{org}/{project}/stats/?stat=rejected&resolution=1h
```